A law-practice software team runs its MCP tunnel for Claude Enterprise with Docker Compose in staging and Helm in production. They need Claude to reach their private identity provider for OAuth sign-in and wonder which file to edit in each place.

The change is a new route to the authorization server. Here `docs` is the MCP server and `auth` is the authorization server:

```yaml
routes:
  docs: http://docs-mcp.example.corp:8080
  auth: https://sso.example.corp:8443
```

For Helm, Argo CD, or `kubectl apply`, the route goes under `gateway.config.routes` in the chart values.

Docker Compose takes two edits. The route goes under `routes` in `config/mcp-proxy.yaml`, and its name goes under `servers` in `config/tunnel-client.yaml`:

```yaml
servers:
  - name: auth
```

Production therefore needs one change to its values, while staging needs both configuration files updated.